**The handler signature for Go tool runner tools**

A handler, the function behind a tool in the Claude Go SDK's tool runner (beta), has the signature `func(ctx context.Context, input MyInput) (anthropic.BetaToolResultBlockParamContentUnion, error)`, where `MyInput` is your own input struct. The tool runner invokes it when Claude calls the tool. For a text answer, the handler sets the union's `OfText` field to a pointer to an `anthropic.BetaTextBlockParam` and returns `nil` as the error.

```go
func(ctx context.Context, input MyInput) (anthropic.BetaToolResultBlockParamContentUnion, error) {
	return anthropic.BetaToolResultBlockParamContentUnion{
		OfText: &anthropic.BetaTextBlockParam{Text: "20°C, Sunny"},
	}, nil
}
```